A retryable 503 is what the Messages API sends back when a Claude Platform workspace's requests fail because your key management service is out of reach. That service stores the customer-managed key (CMEK) with which Anthropic encrypts the workspace's data. To recognize the case, check the error code, which is `cmek_key_unreachable`. Restore access to the key management service to fix the cause, and send the affected requests again.